The report-builder skill in Anthropic's Small Business plugin honors four output preferences besides its default HTML page: docx, md, notion and canva. For docx or md, Claude delivers the same content as a DOCX or markdown file. For notion, it creates a Notion page via the connector at a named destination, never overwriting. For canva, it creates a Canva Doc via the Canva connector, a new design each run, named with the date, with tables turned into lists. If Notion or Canva is not connected, Claude falls back to the HTML visual artifact and says why. The XLSX workbook ships alongside in each case.